An app adds a sign-in scope and has an already linked user sign in with Claude (beta) again. What changes depends on offline access, the approval that lets the app keep its access. With it, the existing link adopts the new scopes, and the earlier tokens end. Without it, neither the link nor its tokens are touched. Either way, for requests limited to sign-in scopes, the link, called a sign-in connection, has the same ID as before.